Users at Fatima's logistics firm keep their laptops awake and connected, yet long Claude jobs on remote servers still die when tokens expire. She checks what Claude Desktop needs to renew a credential in an SSH remote session, where the Claude Code engine runs on the host:

* **Credential helper**: it must issue a new token when it runs again, and `inferenceCredentialHelperSilentRefreshEnabled` must stay `true`.
* **Identity provider sign-in**: the identity provider must issue a refresh token.
* **LLM gateway**: it must answer an expired token with HTTP 401 or 403. Renewal after a 403 requires Claude Desktop 5.11492.5 or later.

Fatima also looks at how the session starts. If the host's launcher starts Claude Code, or the engine uses an AWS or Google sign-in on the host, Claude Desktop passes no inference credential and renews none.